**The Agent Skills Cookbook**

The Agent Skills Cookbook is the place to find examples of building custom Skills for Claude. Agent Skills extend Claude's capabilities with specialized expertise, and Anthropic provides four pre-built ones in the Claude API: `pptx`, `xlsx`, `docx` and `pdf`. A custom Skill is one that a developer creates, carrying domain-specific expertise of the developer's own. The Cookbook's introduction to Skills is at https://platform.claude.com/cookbook/skills-notebooks-01-skills-introduction.